The prefix check, which rejects changes to `system`, `tools`, or messages ahead of a returned thinking block, can reach back across a model switch. When a running conversation moves to Claude Opus 5.6 from Claude Opus 5.5, Claude Sonnet 5.5 or Claude Sonnet 5.6, thinking blocks from before the switch are covered too. From Claude Opus 5, 4.8, 4.7, 4.6, 4.5, 4.1 or Claude Sonnet 5, an edit can fail only if the conversation already has blocks from a model with preserved thinking, such as Claude Opus 5.6.